**`mid-conversation-output-config-2026-07-01`**

This beta value turns on per-message effort, the feature that lets a `system` message change Claude's effort level mid-conversation on select models. It is normally sent as a beta header. The Amazon Bedrock InvokeModel API (`bedrock-runtime`) takes it in the `anthropic_beta` array of the request body instead. A request that contains an effort message but lacks the header gets a 400 error, `messages.N.output_config: Extra inputs are not permitted`. The `N` stands for the index of the `system` message within `messages`.